**Q: Homebrew tells me `Error: Cask 'claude-code' is unavailable: No Cask with this name exists`. I guess Claude Code isn't on Homebrew after all?**

Claude Code is on Homebrew, and `claude-code` is the right cask name. Homebrew prints this error when your local copy of its cask index is older than the cask's publication, so your machine doesn't know about it yet. Refresh the index, then retry the install:

```bash
brew update
brew install --cask claude-code
```

A stale index is also the usual reason Homebrew installs an older Claude Code version than you expected. Even with a fresh index, the `claude-code` cask follows the stable channel and typically trails the latest release by about one week.